**Worked example: from a new rule to a draft policy fix**

Suppose a compliance lawyer uses regulatory-legal, the Regulatory Counsel Plugin in Anthropic's claude-for-legal repository, and wants to know whether anything has changed. She starts with an on-demand check:

```
/regulatory-legal:reg-feed-watcher
```

The skill checks the regulatory feeds at that moment and reports what's new. One change looks relevant, so she runs `/regulatory-legal:policy-diff [reg]`, naming that regulation. The diff compares the change against her indexed policies. Had her policy library not been connected, it would have run against whatever text she pasted.

Next she opens `/regulatory-legal:gaps`, the tracker of gaps that have been flagged and not yet closed. For proposed rules she would turn to `/regulatory-legal:comments`, which reviews open comment periods for NPRMs (notices of proposed rulemaking), logs decisions and tracks deadlines. Both skills load gap-surfacer, a reference skill holding their shared tracker framework.

To close a gap she invokes `/regulatory-legal:policy-redraft`. The result is a proposed marked-up redraft of the policy. It is a first draft for internal review and makes no direct edit to the original policy documents.

She then reads the citation tags. A citation retrieved through a connected research tool shows its source and can be traced back. One drawn from the model's knowledge or from web search is marked `[verify]` or `[verify-pinpoint]`, and she checks it against a primary source before anyone relies on it.

The plugin's README treats all of this output as a draft for attorney review and not a legal conclusion: the lawyer reviews, verifies and decides. It says privilege markers are applied conservatively, and that filing, sending or executing requires explicit confirmation.